**I'm setting up my first Zoom Phone integration with the Zoom plugin for Claude. I assumed one general phone scope would cover every call I make. Is that how it works?**

Don't count on that. A scope is a named permission that an app needs in order to call an operation, and in the Zoom Phone API scope names are defined per operation. The Phone reference file in the Zoom plugin (anthropics/knowledge-work-plugins repository) notes that operations frequently use granular scope names. Its instruction is to check the Zoom API Hub operation page for the exact scopes before implementation. So if your integration lists auto receptionists and also adds alert settings, look up each of those operations on the API Hub before you write the code.